Marcus inherited a single repository that holds a university's course registration system, its billing code, and a decade of half-finished cleanups. It runs to several hundred thousand lines. He has used Claude Code on small projects and wonders how to keep it useful on something this big and untidy.

Anthropic's on-demand webinar "Claude Code Advanced Patterns: Subagents, MCP, and Scaling to Real Codebases" covers context strategies meant to keep Claude Code effective in "large, messy, real-world codebases." It names three strategies for large repos. The first is structuring the CLAUDE.md file for monorepos, meaning repositories like Marcus's that hold many projects together. The second is managing context windows, the amount of material Claude works with at once, across hundreds of thousands of lines of code. The third is keeping Claude focused on the task at hand.